The night before a server cleanup, an administrator at a veterinary-clinic software company finds a base64 string in an old environment file and is about to delete it as clutter. The string is the `store.credentials_encryption_key` of their self-hosted Claude Managed Agents server, which encrypts the credentials stored in the PostgreSQL database. If the only copy is lost or overwritten, the credentials that it encrypted are lost too, so the administrator should keep it.

Setting `store.allow_unencrypted_credentials` to `true` lets some servers start without a key, but it would not help here, because this database has already had one. A key stays necessary in four cases: the database has ever had a key, the install uses Docker Compose, `git.allowed_hostnames` is set, or OAuth credentials are stored without a secret manager.